Three to five personas is the sweet spot, and a larger set stops being actionable. Those personas should be distinguished by what users do, because behavior is a better predictor of product needs than age, gender or location. Both points come from the list of common persona mistakes in the synthesize-research skill, which belongs to the product-management plugin in Anthropic's knowledge-work-plugins repository and names "demographic personas" and "too many personas" as errors.